If a watch (Claude's continuing work on a pull request) never starts after `/ship` or `/steward` in Claude Code, check whether you are in plan mode, `bypassPermissions` mode, or a background session, because none of the three starts one. If Claude pauses at every prompt, that is how Manual mode and `acceptEdits` mode work. To leave the pull request in Claude's hands without attending to prompts, select auto mode.